**Q: I'm new here and want to run Claude Managed Agents on our own infrastructure. How do I get access to the self-hosted version?**

Get in touch with your Anthropic account team, which handles requests for access to self-hosted Claude Managed Agents.

It's also possible that your company already has it. If you're a member of a Claude Console organization that has been given access, sign in to the Claude Console at https://platform.claude.com and switch over to that organization. Once you've switched, reload the self-hosted documentation page that you were trying to read.